**Look for "Google Cloud" in the workspace setting's name**

A quick test separates the accepted workspace settings from the harmful ones when `ant` 1.43.0 or later calls Claude Models on Google Cloud (Anthropic managed). The pair without "Google Cloud" in the name, `ANTHROPIC_WORKSPACE_ID` and `--workspace-id`, adds a header that the platform rejects, so unset the variable and omit the flag. The pair with it carries the `wrkspc_` value correctly: the variable `ANTHROPIC_GOOGLE_CLOUD_WORKSPACE_ID` or the flag `--google-cloud-workspace-id`.